**Updating prompts for Claude Sonnet 5.6, or starting a new app**

*Our prompts were written for an earlier Claude model. Can Claude refresh them for Sonnet 5.6 without "fixing" things I like? I'd also welcome a small sample app to learn from.*

There is a `/claude-api` command for each request. To have Claude update the project's prompts for Claude Sonnet 5.6, use this one, whose second sentence restricts the fixes to behavior that you confirm:

```text
/claude-api update this project’s prompts for claude-sonnet-5-6. Only fix behavior that I confirm.
```

For a fresh start with no existing project, ask Claude to build a small app on the model:

```text
/claude-api build a small app that uses claude-sonnet-5-6
```